**Study notes: two time limits and two kinds of key on Claude Platform on AWS**

Claude Platform on AWS gives Anthropic-operated access to the Claude API with AWS authentication. Several of its authentication rules sound alike, so these notes set them side by side.

**12 hours belongs to short-term API keys.** These keys serve browsers, simple scripts and other places where SigV4 signing isn't practical. A per-language token-generator package mints the key, and the client takes it as `api_key`. Twelve hours is only the ceiling. The key ends sooner if you asked for a shorter duration or if the AWS credential behind it expires first.

**6 hours belongs to Managed Agents sessions.** A session that receives no user events is running autonomously, and it can do that for 6 hours at most before it needs reauthentication. The remedy is to send a user-role event of any kind, after which the session continues.

| Limit | Applies to | What it bounds |
|---|---|---|
| 12 hours | Short-term API key | Longest possible lifetime of the key |
| 6 hours | Managed Agents session | Longest run without user events |

**An AWS-Console API key is not a Console-generated environment key.** The distinction matters for the workers that serve a self-hosted Managed Agents environment. On this platform they authenticate with IAM/SigV4 or an AWS-Console API key plus the managed policy named `AnthropicSelfHostedEnvironmentAccess`. An environment key generated in the Console does not work against the AWS endpoint.